**A Conversation About an "Edit Message" Button**

Two developers are planning a chat assistant on the Claude API that runs on Claude Haiku 5.5.

**Priya:** Users will be able to fix an earlier message and resend the conversation. It worked in our Claude Haiku 4.5 prototype.

**Tomás:** That is one of the breaking changes. We replay thinking blocks, the parts of earlier responses that hold the model's reasoning. On Claude Haiku 5.5, editing an earlier turn invalidates those replayed blocks. The behavior is called preserved thinking.

**Priya:** I never enabled thinking, though.

**Tomás:** Claude Haiku 5.5 has it on by default, and adaptive is the only kind it supports.

**Priya:** My logs show no reasoning at all.

**Tomás:** Empty logs don't mean it's off. Claude Haiku 5.5 omits thinking text by default. Set `display: "summarized"` and you'll get summaries.

**Priya:** Could we turn thinking off instead?

**Tomás:** Under one condition. This setting is accepted only at effort `high` or below:

```
thinking: {type: "disabled"}
```

On this model `effort` goes from `low` up to `max`, and it's `medium` unless we change it. If we raise it above `high`, disabling is no longer accepted.

**Priya:** The other team uses Claude Sonnet 4.6 for long transcripts. How does it handle thinking?

**Tomás:** It's a previous-generation Sonnet that supports adaptive thinking, and adaptive is the mode recommended for it. Its context window is 1M tokens with 128K max output, the same limits as Claude Haiku 5.5, so transcript length alone doesn't separate the two.